Keeping agents to an approved set of sites and shutting out particular sites are separate approaches on self-hosted Claude Managed Agents, and a server can't use both at once. The first is `web_tools.allowed_domains`, which covers the listed domains and their subdomains. The second is `web_tools.blocked_domains`. Whichever list is in place, every search query from an agent is still sent to the search service.